**What does the go-to-market agent that Cox and Accenture are piloting actually do?**

It is meant to carry a business prospect through the whole sales funnel, from the first signal of interest to contract close. Anthropic's case study on Cox Communications, dated June 29, 2026, calls it an agentic go-to-market capability and Cox's most ambitious system, and says it was still in pilot at that time, with Cox and Accenture building it.

Along the way, the agent generates ads and places them through Amazon Ads, builds a landing page tailored to each prospect, and moves the opportunity forward on its own.